`<documents>` is the outer XML tag of a multidocument prompt for current Claude models, including Claude 4.6 and later models and Claude Haiku 4.5. It holds one `<document index="n">` element per file. Each element has a `<source>` subtag, any other metadata subtags, and the text in `<document_content>`. The request is written after the closing `</documents>` tag.

```xml
<documents>
  <document index="1">
    <source>annual_report_2023.pdf</source>
    <document_content>
      {{ANNUAL_REPORT}}
    </document_content>
  </document>
  <document index="2">
    <source>competitor_analysis_q2.xlsx</source>
    <document_content>
      {{COMPETITOR_ANALYSIS}}
    </document_content>
  </document>
</documents>

Analyze the annual report and competitor analysis. Identify strategic advantages and recommend Q3 focus areas.
```